`strict: true` on a Claude API tool enforces the tool's JSON Schema, and requests that use it have a defined retention rule for message content. Prompts and responses are not retained beyond the API response. Two exceptions exist: a model's own data retention requirements may apply, and content may be retained where that is needed to comply with law or combat misuse. Tool schemas follow a different rule, since strict tool use caches them for up to 24 hours since last use.